Ingrid builds typed client code for an insurance firm's internal tools. Before she wires up the button that removes an agent setup, she wants to define a data structure for whatever comes back from the server.

The Delete Environment endpoint of the Claude API (beta), `DELETE /v1/environments/{environment_id}`, returns a `BetaEnvironmentDeleteResponse` object, and it has three fields. The `type` field names the kind of response; its value is always `"environment_deleted"`, which is also its default. The `environment_id` field is a string holding the environment identifier. The `id` field is a string that holds the identifier too, but it is deprecated in favor of `environment_id` and always carries the same value.

Ingrid models `type` as a fixed literal, reads the identifier from `environment_id`, and marks `id` as deprecated in her own definition.